`IMeetingChatController`, the chat controller of the Zoom Meeting SDK, exposes four methods that the Windows chat example in the Zoom plugin for Claude lists in its architecture outline. `SetEvent` registers a chat event listener, `GetChatMessageBuilder` returns an `IChatMsgInfoBuilder`, `SendChatMsgTo` sends a message, and `GetChatStatus` completes the list.

```
SetEvent(IMeetingChatCtrlEvent*)
GetChatMessageBuilder() → IChatMsgInfoBuilder
SendChatMsgTo(IChatMsgInfo*)
GetChatStatus()
```